**What happens to a header when the Agent Proxy strips it? Same as redaction?**

It goes further. When a header is listed in `SELF_HOSTED_AGENT_PROXY_STRIP_HEADERS`, the self-hosted Agent Proxy removes the session's header from every request it decrypts. Neither the destination host nor your request hook (the optional executable that can block or answer requests) receives it, and the check sent to Anthropic carries the header's name alone. Redaction, by contrast, still passes the real value to the host and the hook.

There is one case where the host does see a header with a stripped name: if a saved credential sets that header, the host still gets it.